Pass the request on, print the status, return the response: those three steps make up a logging middleware for Claude API calls in the beta Anthropic Rust SDK. Each step is one line inside an async closure:

```rust
let log = middleware::from_fn(async |request, next| {
    let response = next.run(request).await?;
    println!("{}", response.status());
    Ok(response)
});
let client = ClientBuilder::from_env().middleware(log).build()?;
```

Forwarding is done by `next.run(request)`, and the function that turns the closure into middleware is `middleware::from_fn()`.